Carlos added AWS access keys to his Claude apps gateway's upstream for Claude Platform on AWS, intending to move off the API key. He left the old key in place as a spare, and requests still authenticate with it.

That is the defined order. An `anthropicAws` upstream (Claude Code v2.1.198 or later) has two auth modes: an API key or SigV4, AWS's request signing. The key goes in `auth.api_key` and is sent as `x-api-key`, not as a bearer token. When SigV4 credentials are also set, the API key takes precedence.

To use SigV4, Carlos removes `api_key`. He can keep explicit keys or empty the block:

```yaml
    auth: {}
```

An empty `auth` block uses the AWS SDK's default credential chain, the same chain the gateway's Amazon Bedrock upstream uses.